**Q: Our standard gateway template rejects any token ID it has already seen. Should I leave that on for Claude Tag's federated agent access?**

Turn it off. A gateway for Claude Tag federated agent access shouldn't do per-request replay detection. Claude reuses a token for a session's requests to the same gateway for about five minutes, or until the gateway answers 401 to it, so the same `jti` (token ID) legitimately appears on many requests. A gateway that treats a repeated `jti` as a replay ends up rejecting almost everything Claude sends. Rely on four checks instead: the token's signature, its audience, its expiry, and its subject.